**Q: My Claude Opus 4.7 job drafts a six-section report. Can I run it on the cheapest setting without the quality falling apart?**

You can try, with a safeguard. The setting is effort, passed as `output_config.effort` in the Messages API, and it controls how many tokens Claude spends on a response. On Claude Opus 4.7, `low` is efficient but works best on short, scoped tasks. For a task with multiple sections, such as your report, pair `low` with an explicit checklist of what to cover.

If that falls short, `medium` is meant for the average workflow that needs good results at reduced cost. One step up, `high` targets advanced use cases that still have to balance intelligence against token consumption, and it is often the best balance of quality and token efficiency.